**Q: Do I have to write in my system prompt where the memory directory is, or the agent won't find it?**

You don't. Claude Managed Agents automatically adds a short description of each memory store mount to the system prompt. That note covers five things: the store's display name, its mount path, its access mode, the store's `description`, and any `instructions` you passed when attaching it. Your part is supplying useful text for those fields. Write a `description` that says what the store contains when you create it, and use `instructions` on the session's `memory_store` resource for guidance specific to that session. Memory stores, which persist information across sessions, are a beta feature.